**Q: I'm brand new to this. If I start the Claude Academy course on deploying Claude Enterprise, what will I run into first? I'd like to know before I invite colleagues to take it with me.**

You begin with a part called "The plan". In "Deploying Claude Enterprise with confidence", that opening part contains three lessons. The first is "Five decisions and the frame", whose title echoes the course subtitle, "The five decisions that shape your rollout". The second is "Owners and intake", and the third is "Prerequisites". After those three lessons, the course moves on to its second part, Structure & Identity.